Every MCP server or gateway that checks your agents' tokens should hold a new public key before any self-hosted Claude Managed Agents server signs with it. The old key must also remain published for as long as tokens signed with it are unexpired. Together these rules give the order for a planned agent identity key change: publish, wait for all receivers, switch signing, and keep the old key in the published set (see `published_key_files`) until its tokens expire.